Market researcher belongs to the research and client coverage group of Anthropic's ten pre-built finance agent reference architectures, which are customizable templates for running Claude on financial services workflows. This agent tracks sector and issuer developments. It also synthesizes news, filings, and broker research, and it flags items for credit and risk review.